**Service accounts for GitLab pipelines and HCP Terraform runs**

Automation that runs in GitLab pipelines, or in HCP Terraform runs on a self-hosted agent, can act as an Anthropic service account created with Terraform. The Anthropic Terraform provider's repository has a complete configuration for each case, and each one creates a workspace plus the service account, using an `org:admin` profile as the credential. For GitLab the example is `federated-ci-gitlab`; for HCP Terraform on a self-hosted agent it is `federated-ci-hcp-terraform`.